# Questions and answers on the geometry estimate contract

These answers concern the geometry estimate, the part description that the `quote-build` skill derives hours from in the claude-for-manufacturing plugin (anthropics/claude-plugins-official on GitHub).

**Does every hole need its own feature row?**
No. A row covers one feature or one patterned feature set. It requires `type`, `count`, `dimension` (with units, as read), `tolerance_driver`, `reading_basis` and `source_ref`. Types include face, pocket, through-bore, hole pattern, fillet, chamfer, slot and thread.

**Can a feature be listed without a reference?**
It cannot. The `source_ref` must give the view and zone, or the note number.

**What does `tolerance_driver` flag?**
It is true when the process is decided by the tolerance and not by the geometry, as with a reamed bore, a flatness callout or a KC (key characteristic).

**What if the drawing gives a feature no tolerance?**
Provided no general note applies either, `tolerance` is null and the feature joins `unreadables`, the list of what could not be read.

**What happens when there is no drawing?**
On path A, built from text specifications, every row has `reading_basis` set to `from_text`. On path C1, a row read from a STEP file has no tolerance to read: `tolerance` is null, the basis is `unreadable_flagged`, and the row is on `unreadables`.

**Where does a setup's `machine_class` come from?**
It is a class from `### Machining data` in the Plant context, or the class as named when that section is absent. Each entry in `setups`, a list marked "Degrades", also has `setup_seq`, `faces` and `fixture_note`.

**Why are bodies and sketches listed around each design step?**
Until Fusion restarts, its connector can replay an earlier script into each later call and add unrequested geometry. Listing them before and after every step catches this, and the required `document_integrity` object carries the result with the estimate.